**The upload directory for `file_upload` is not the download directory**

`file_upload`, an optional member of the Claude API's browser use tool (`browser_toolset_20260801`), should draw from a dedicated, allowlisted directory that holds only files meant for the task. The browser's download directory is the wrong choice for that role. Pages can cause the browser to download files, and if uploads are allowed from the same place, every one of those files becomes uploadable.